Will a stale thinking block always be removed from a Claude batch request? Not on every model. When earlier content in the conversation was changed and the item says nothing about how to respond, the API drops the blocks that no longer match what preceded them, but some models can allow those blocks to pass instead. Neither path produces the "bound to a different conversation" 400. Both outcomes belong to a Message Batches item whose `params.thinking.block_binding.prefix_mismatch_behavior` is unset, so an explicit value such as `"error"` changes the picture.